**How much was shared, and through which connector?**

Daniela, a platform engineer, is building an inventory table. Each row should say which Claude artifact lets viewers use a teammate's connector, which connector it is, and what the teammate approved.

The Compliance API activity `claude_artifact_connector_share_created`, returned by `GET /v1/compliance/activities`, is logged when a member turns on Live sharing for a connector (MCP server) on an artifact. It fills most of her columns:

- `claude_artifact_id`: tagged ID of the artifact the connector was shared on.
- `mcp_server_id`: tagged ID of the member's shared connector.
- `approved_call_count`: the number of distinct connector calls the member approved in this share.

Her planned column listing each approved call cannot come from this activity. The record holds the count only, and the calls themselves are not part of it.